# Troubleshooting: Validate Plugin Marketplace Repository

This entry covers `POST /v1/organizations/plugin_marketplaces/validate_repository`, the Plugins API endpoint that checks whether a marketplace in a public GitHub repository would synchronize into claude.ai. It is open only to Claude Enterprise organizations without HIPAA readiness enabled.

**The response is a 400 and the `repository_url` is suspect.**
Check the URL against each rule:
- The scheme is `https://` and the host is github.com.
- Any port is 443 or 80.
- No credentials appear in it.
- The path is exactly `owner/repo`, optionally ending in `.git` or `/`.
- The length is at most 2,048 characters.

**The response is a 400 and the `ref` is suspect.**
The optional `ref` selects a branch or commit. It is rejected when it is an empty string, runs past 255 characters, contains `..`, or includes any character besides ASCII letters, digits, `.`, `_`, `-`, `+` and `/`.

**The request succeeded, but the report says `valid: false`.**
One possible cause is that the endpoint could not find what you pointed it at. A missing repository, a private repository, or an absent branch or commit is reported in this way instead of being refused. Look closely at shortened commit hashes: any acceptable `ref` that is not a 40-character SHA is treated as a branch name, so an abbreviated SHA with no matching branch produces `valid: false`.

**The response is a 403.**
Read `error.details.error_code` in the body. Beyond the general HTTP errors that any method can return, this endpoint has one error code of its own, `sandbox_egress_restricted`, which comes with HTTP status 403.